Spreadsheet formulas at a wholesale florist glue a channel's name onto its Slack ID, producing values such as `C0123ABCD-orders`. A developer feeds that column into a script that filters Claude's Slack setup, and each row is rejected.

The Claude Tag API, in beta for Claude Enterprise organizations only, checks Slack's own IDs in a query parameter or under `slack` in a request body. It returns `400` when the ID:

- has anything other than capital letters and digits after its first letter, which catches the hyphen and lowercase name here,
- is longer than 32 characters, or
- starts with the wrong letter, as an API-issued `slch_` or `slws_` ID does.

The script should send the bare Slack ID, starting with `C` or `G` for a channel, and `T` for a workspace or `E` for an Enterprise Grid.